The `open` command built into macOS launches a Claude Code deep link from the shell. It passes the `claude-cli://` URL to the handler that Claude Code has registered on the machine:

```bash
open "claude-cli://open?repo=acme/payments&q=review%20open%20PRs"
```

On success, Claude Code starts in a new terminal window with the prompt "review open PRs" pre-filled. The `repo` parameter points the session at a local clone of `acme/payments` that Claude Code has seen before.